A Claude apps gateway that needs to handle more simultaneous requests can grow in two ways. The first is to run more replicas. The second is to lift each replica's cap on concurrent upstream requests from its default of 256; any whole number from 1 to 65535 is valid, and the container must be restarted afterward. Since each open request takes up memory in the gateway process, monitor memory after the change. The cap is set on the gateway container with this environment variable:

```bash
BUN_CONFIG_MAX_HTTP_REQUESTS=1024
```